`http://mcp-proxy:8080` is the value that a Docker Compose install of a Claude Enterprise MCP tunnel should have for `proxy.url` in `config/tunnel-client.yaml`. Verify it along with the proxy's own logs, which hold the error to look up on Helm as well as on Docker Compose. The result that sends you to these places is a failed `local proxy` check in the output of the tunnel client's `doctor` command.